**Q: I've worked in client onboarding for years, so I care about traceability. My understanding is that the kyc-rules skill in Claude's Operations plugin gives more than a bare risk score and actually cites the rule behind each result. Have I got that right?**

Yes. According to the Operations plugin's listing in the Claude marketplace, kyc-rules applies the firm's KYC/AML ("know your customer" and anti-money laundering) rules grid to a parsed onboarding record and does three things. It assigns a risk rating, it lists every rule outcome with the rule cited, and it flags what is missing or escalation-worthy.

Order matters here. The skill works on a record that has already been parsed, so it is meant to be used after kyc-doc-parse, the plugin's skill for converting an investor or client onboarding packet into structured KYC fields.